Say a Claude Managed Agents session has left a summary and two data exports in `/mnt/session/outputs/`. Bringing them into an application takes two steps: find out which files the session wrote there, then fetch each one by its ID. The first step is a Files API listing filtered by `scope_id`, written in the TypeScript SDK as `client.beta.files.list({ scope_id, betas: ["managed-agents-2026-04-01"] })`. The filter covers what that particular session saved in the outputs directory. The second step is `client.beta.files.download(id)`, called three times in this case, once per file.